Luis, a platform engineer, keeps hearing teammates say they should "write a server" for their Claude integrations, and he has been asked to prototype both the server and the program that connects to it. He needs a guided path through both sides.

The "Model Context Protocol" module of the Claude Academy course "Claude on Google Cloud" provides one for MCP, the Model Context Protocol. After introducing MCP, it covers MCP clients, defining tools with MCP, the server inspector and implementing a client. It continues with defining resources and accessing them, then defining prompts and using prompts in the client. A review lesson and a quiz finish it. Working through the module, Luis meets tools, resources and prompts in turn. The course uses Claude Haiku 4.5 on Google Cloud's Vertex AI.